**Fixing a typo in a Claude Enterprise invite**

*Sent an invite to the wrong address via the Admin API. Which call edits it?*

To change the email address or the role on a pending Claude Enterprise invitation, you replace it instead of editing it. Withdraw the existing one with `DELETE /v1/organizations/invites/{invite_id}`, then create a fresh invite with the right details using `POST /v1/organizations/invites`. Both calls need the `write:members` scope on your Enterprise Admin API key.

Check the status before you start. Withdrawal works only while an invite is `pending`, meaning the recipient hasn't accepted and its `expires_at` hasn't passed. An invite that already reads `accepted` or `expired` can't be withdrawn.